Claude Duet (research preview) can be steered by adding a line to the request message. The line can say where to look and which apps to use: "Use last month's report in my Drive as the template." It can name the kind of result wanted: "Turn what you find into a one-page summary I can forward to my team." It can also put recurring work on a schedule: "Do this every Friday afternoon." Claude Duet won't always ask for approval before important actions when it runs a scheduled task.